An interior-design app drafts room plans with the Claude API. To see whether another Claude model would be quicker, a developer changes only the model name in a scratch script and starts the stopwatch.

That timing won't represent production. Changing models on Claude Platform is a migration: a candidate model can have breaking changes, meaning differences that require the request code to be adjusted. A benchmark counts only when the candidate runs the way it would ship, so the developer applies that model's breaking changes first and times it afterward.

The live app needn't be touched for this. The changes can go in a test runner or behind a flag, once per candidate. The full migration is reserved for the one model the team then decides to move to, after comparing seconds per completed task on the eval.